`permission_policy` is a field that any `configs` entry of the Claude Managed Agents (beta) toolset, `agent_toolset_20260401`, can set. It governs how calls to that entry's tool are handled: they run without confirmation, they require confirmation, or they go to the server, which evaluates each call. The Java and PHP SDKs name the field `permissionPolicy`, and the C# and Go SDKs name it `PermissionPolicy`.